**Typo in the server URL of my `wag` credential. Can I patch it?**

No, you replace the credential. A `wag` credential sets up workload authorization grants (in beta, by request) in Claude Managed Agents, and its fields are immutable. When you create the new one, the `auth` object has `type` set to `"wag"` and `mcp_server_url`, the server's `https` URL as declared on the agent. It can also include the optional `scope` and `aud_tenant` fields, and the MCP server's documentation tells you which of those to set.

```json
{
  "type": "wag",
  "mcp_server_url": "https://mcp.example.com/mcp",
  "scope": "tickets:read"
}
```

Changing `scope` or `aud_tenant` later also means replacing the credential.